**Does this saving change the output quality?**

Before adopting a Claude API cost reduction, a team can ask whether it puts quality at stake. For one common lever the answer is no: serving repeated context from a cache lowers spend and leaves quality untouched. That lever is prompt caching, which Anthropic classes as a free win. For another the answer is yes: the same model runs cheaper and faster but with less intelligence. That one is effort, classed as a tradeoff, and raising it back is worth considering if quality falls short.